**Q: We're taking our Zoom RTMS service to production with workers in several regions. My plan is to read the region out of the server URL and hand the stream to a worker there. Is that the recommended approach?**

Yes. The RTMS connection architecture guide in the partner-built Zoom plugin for Claude recommends that, for production, you route to workers in the same region as the Zoom server, and the reason it gives is lower latency. The region is identified by the code inside the server URL. With `wss://rtms-sjc1.zoom.us/...`, the code `sjc` means San Jose, California, so a worker in that region is the match. The other listed codes are `iad` (Washington DC), `sin` (Singapore), `fra` (Frankfurt, Germany) and `syd` (Sydney, Australia).